Adaptive thinking is the mode in which a Claude model decides for itself how much to think, with the effort parameter steering that decision. On Claude Fable 5, adaptive thinking is always on, and the effort parameter defaults to `high` on the Claude API. Adaptive thinking should not be confused with extended thinking, which is the manual mode found on earlier Claude models and set through `budget_tokens`.